**Q: I cloned anthropics/claude-quickstarts to try the daily-brief agent. Where do I change its instructions, and where do I change when it runs?**

Those are two different files in the daily-brief quickstart, a scheduled Claude Managed Agents app that posts a weekday Slack brief. `agents/daily-brief/agent.md` defines the agent: its frontmatter (the settings block at the top) holds the model and tools, and its body holds the run steps the agent follows. `agents/daily-brief/deployment.md` defines the scheduled deployment: the schedule, time zone, budget, vault and memory stores, with the first message as its body. Edit `agent.md` to change the model, the tools or the steps. Edit `deployment.md` to change the schedule, the spending cap or the first message.